The bug list for a sailing-logbook service has two entries about people who create accounts while adding its connector in Claude. Some come back from approving the sign-in and the server has lost Claude's request. Others submit a form and the browser never leaves the page.

Both symptoms match known server settings for sign-up from your connector, the **Continue with Claude** flow in the beta of signing in with Claude.

For the lost request, the developer checks the session cookie. If it is `SameSite=Strict`, it should be changed to `SameSite=Lax`.

For the stuck page, the developer checks the Content Security Policy. A `form-action` directive can block the redirect that follows a form post. The fix is to add two entries to that directive: `https://auth.claude.com` and the origin of Claude's `redirect_uri`.